# Ticket: serve the deploy server's MCP tools from a Go worker

**Goal.** Give our Claude Managed Agents (beta) agent access to the internal deploy server, which speaks MCP (Model Context Protocol). Its tools will be declared as custom tools and served by a worker in our self-hosted sandbox.

**Why Go is viable.** Serving uses `EnvironmentWorker`, which only the Go, TypeScript and Python SDKs include. TypeScript is the fallback if staffing changes.

**Acceptance criteria**

- The MCP SDK is installed next to the Anthropic SDK, since the client-side MCP helpers rely on it: `go get github.com/modelcontextprotocol/go-sdk`. The TypeScript fallback would use `npm install @modelcontextprotocol/sdk`.
- The worker converts the server's tools with `mcp.NewBetaTools()` and registers them together with the built-in toolset, `agenttoolset.BetaAgentToolset20260401()`. In TypeScript the pair is `mcpTools()` and `betaAgentToolset20260401()`.
- The declaring program and the worker both connect to the same MCP server and list its tools. If the listing is paginated, all pages are declared and the worker lists those same pages.
- Each wrapped tool carries a permission policy. The field is `PermissionPolicy` in Go and C#, `permissionPolicy` in Java and PHP, and `permission_policy` in the other SDKs. Leaving it out yields `always_allow`, the default for custom tools. The `always_ask` default belongs to the MCP toolset and does not carry over to wrapped tools.

**Note for the platform team.** Their tooling is in other languages, and the helpers there need these packages: `ModelContextProtocol` for C#, `com.anthropic:anthropic-java-mcp` for Java, `mcp/sdk` through Composer for PHP, the gems `mcp`, `faraday` and `event_stream_parser` for Ruby, and `rmcp` with the features `client,transport-streamable-http-client-reqwest` for Rust. None of those five SDKs has `EnvironmentWorker`.